**Inference geography rule for delegating agents**

Inference geography is pinned through `inference_geo` in the `model` of an agent definition. Claude Managed Agents (beta) allows two arrangements for an agent and the saved agents in its `subagents.predefined_agents` and `workflows.predefined_agents` lists: every one pins the same geography, or none pins any. A mismatch in either list draws a 400 validation error. The check runs at two moments, when the agent is saved and when an override at session creation changes any of the pins. The lists are settings of the `multiagent_20261001` type, unavailable on Amazon Bedrock.